# Questions about session files on self-hosted Claude Managed Agents with Docker Compose

**Where do a session's files live?**

A session works inside a sandbox. If it has a `/workspace` volume, that volume is separate storage with its own name. Docker Compose deployments name it `<project>-ws-<session-id>`: the project, then `-ws-`, then the ID of the session.

**What if a session has no `/workspace` volume?**

Its files share the fate of its sandbox and are gone once the sandbox is gone. That matters before a pause, because pausing an agent ends the sandboxes of its sessions, including idle ones. Unpausing restores no processes, logs, or files that were outside a `/workspace` volume.

**My session has a volume. Can I leave the agent paused for as long as I like?**

Don't rely on that. Idle time can go on adding up while the agent is paused, so the pause by itself doesn't shield the volume from idle cleanup. A session that has passed its idle limit can lose `/workspace` soon after the unpause.

**I made a `tar` archive of the volume. How do I know that it's good?**

Make two checks. First, the copy must have printed no error. Second, the archive's listing must contain the files that you expected to save. For an archive that you named `workspace.tar`, the listing command is:

```bash
tar -tf workspace.tar
```

**Where should I extract it?**

Into an empty folder, after both checks have passed.